# Questions and answers: the Claude Science desktop app on Windows

**Can I still download the Claude Science desktop app?**
No. The standalone app has closed and is no longer offered for download. Claude Science is now in Claude.

**When did access end?**
It ended on December 16, 2026. For Enterprise, the date was January 8, 2027.

**Is my saved work gone?**
Saved work isn't deleted when access ends. You can add it to Claude at claude.ai/move-claude-science.

The remaining answers describe the old Windows app where it is already installed.

**Does it need special setup behind a company proxy?**
Usually not. The app follows the proxy configured in Windows proxy settings and trusts corporate root certificates installed for the whole computer, so most managed PCs need no Claude Science configuration.

**Which shell does Claude use?**
On Windows, Claude runs shell commands with PowerShell.

**Why won't my custom connector start from a batch file?**
Connectors launched through `npm`, or through a `.cmd`, `.bat`, or `.ps1` file, aren't supported on Windows. A custom connector that runs a local command has to start with `npx`, `node`, `python`, or the full path of a program.

**Where is the Model endpoints section?**
The **Model endpoints** section of **Settings** > **Compute**, which covers NVIDIA BioNeMo NIM, isn't available in the Windows app.